# Troubleshooting: members are signed out of Claude for Government after a break

**Symptom.** Members of one organization in Claude for Government are asked to sign in more often than the tenant administrator intends, usually after time away from their computers.

**Likely setting.** **Session idle timeout**, which applies to all products, signs a member out after a period of inactivity. Any value from 15 minutes to 40,320 minutes (28 days) is allowed. Because an organization or a directory group may shorten the tenant's value (or the default, where the tenant has none), a member can end up with a shorter timeout than the one set for the tenant. Those levels cannot raise it.

**How to check.**

1. Open the **Config** page in the admin portal.
2. Select **Compare config across levels**.
3. Choose an affected member. The view shows each level's value and the one that applies to that member.
4. Note which level set **Session idle timeout**, then do the same for **Maximum session length**, the separate cap that forces a new sign-in even for active members.

**Reading the numbers.**

| Value shown | What it can mean |
| - | - |
| 720 minutes | Matches the current default of 12 hours |
| 1,440 minutes at the tenant | The tenant may have been using the earlier 24-hour default, which was kept as a saved value |
| A lower value at an organization or group | That level shortened the timeout |

**Fix.** Change the value at the level that set it. If the tenant's value is itself too short, an organization owner cannot override it upward, so the change has to be made at the tenant level.